Lena administers Claude for several product teams and keeps a hand-edited spreadsheet noting each team's geography settings. The sheet has drifted, and she would prefer to read the current values straight from Anthropic.

The Claude API's Get Workspace endpoint, `GET /v1/organizations/workspaces/{workspace_id}`, returns a `Workspace` object that includes a `data_residency` object. It has three keys: `allowed_inference_geos`, `default_inference_geo` and `workspace_geo`. Anthropic's example response shows them like this:

```json
"data_residency": {
  "allowed_inference_geos": "unrestricted",
  "default_inference_geo": "global",
  "workspace_geo": "us"
}
```

These are example values. Lena calls the endpoint once for each Workspace ID she tracks and copies the three returned values into her sheet in place of the hand-typed ones.